**Web search and fetch run on Anthropic's servers, so my sandbox's network settings shouldn't affect them. Why does Managed Agents reject my session over `allowed_hosts`?**

The tools do run outside the sandbox, but a Claude Managed Agents cloud environment with `limited` networking still applies its `allowed_hosts` list to them. In that kind of environment, session create and session update compare a web tool's `allowed_domains` with the environment's `allowed_hosts`. If an enabled tool has an entry outside `allowed_hosts`, you get a 400 error.

Either add the host to `allowed_hosts` or take the entry out of `allowed_domains`. Matching in `allowed_hosts` is exact unless an entry begins with `*.`, so `docs.example.com` fits within `["*.example.com"]` but not `["example.com"]`. Self-hosted environments and `unrestricted` networking don't limit these tools.